Security Center is a beta feature that Anthropic lists among the administrative tools for Claude Code for Enterprise. It is found in Organization settings and is available only on Enterprise plans. The feature compares an organization's security settings to Anthropic's recommended configuration, and the comparison applies only where Anthropic has a recommended configuration.